An operations analyst at a retail chain is reconciling last year's report with today's Claude project labels. Several old campaign names that she remembers were archived, and none of them show up in the list she fetches.

That is the default behavior of List Project Tag Values, the Claude Admin API endpoint that returns the values on a project tag key's list. Its optional boolean query parameter `include_archived` defaults to `false`, so archived values stay out unless she asks for them:

```bash
curl "https://api.anthropic.com/v1/organizations/apps/project_tag_keys/$PROJECT_TAG_KEY_ID/values?include_archived=true" \
    -H 'anthropic-version: 2026-10-21' \
    -H 'anthropic-beta: ce-project-tags-2026-10-09' \
    -H "Authorization: Bearer $ANTHROPIC_API_KEY"
```

When fetching further pages, she must repeat the same `include_archived` setting, or the request returns `400`. The Admin API for project tags is in beta for eligible Claude Enterprise organizations.